A department head sees every status marked complete on a trial draft and asks whether recruitment can begin, and for how many participants. The draft came from the clinical-trial-protocol skill in Anthropic's anthropics/healthcare repository, whose example `waypoints/02_protocol_metadata.json` shows where to look:

```json
"enrollment_target": "[from sample size calculation: adjusted_n_total]",
"regulatory_pathway": "[IDE or IND]"
```

The enrollment number is taken from `adjusted_n_total` in the sample size calculation. The pathway is IDE (Investigational Device Exemption) or IND (Investigational New Drug).

The example's `notes` array answers the question about recruitment. It labels the protocol "DRAFT for planning purposes" and lists four outstanding needs: "Requires biostatistician review", "Requires clinical expert review", "Requires IRB approval" and "Requires FDA feedback". IRB means Institutional Review Board. Completed steps in this file do not mean that the protocol has been approved.